Getting an Android app into a Zoom Video SDK session and out again takes four steps, beginning on the server. There, the Video SDK Key/Secret is used to produce a short-lived token. Next, the app initializes the SDK and supplies the token together with a `sessionName` to join. Third comes binding SDK events to the state of the UI. Finally, media is started and stopped explicitly, and SDK resources are cleaned up on leave. This sequence is what the Zoom plugin's Android Video SDK overview, in Anthropic's knowledge-work-plugins repository, calls the primary implementation path.